**Q: So the Queue tab in crm-autopilot's spreadsheet CRM isn't something I fill in separately? It looks like a filter on my deals.**

Right, it is a filter. The crm-autopilot skill in Anthropic's Small Business plugin describes the Queue tab of its lightweight CRM as "a filtered view, not a fourth data set" alongside Contacts, Deals and Activity. It shows every open deal that meets either of two conditions: the deal has no next step, or its next-step date is in the past. According to the skill, the Queue is the tab the owner actually opens, and keeping it current is one of Claude's maintenance duties.